Details of the user's own codebase, rather than general programming concepts, are the intended subject of the `★ Insight` blocks that one Anthropic plugin requests from Claude in Claude Code. These short educational notes are also meant to cover the implementation choices made for that codebase, the patterns and conventions found in its code, and trade-offs and design decisions. The request for this focus comes from the Explanatory Output Style plugin.